**Q: I'm new to OpenShell and `openshell sandbox list` keeps filling up with stopped `shs-*` entries from the claude-quickstarts `openshell/` demo. Why don't they go away, and how do I clear them?**

They pile up by design. The demo's `on-work.sh` stops a session's sandbox when the worker exits, which keeps `/workspace` for the session's next message, and nothing removes the sandbox afterward. This command clears them:

```
openshell sandbox delete $(openshell sandbox list --selector app=shs-openshell --names)
```

Be careful with the timing. The command deletes every sandbox that matches the selector, running ones included, and their decision logs go with them. Run it only when no session is live.